Suppose a developer wants a coding assistant that runs on `claude-opus-5-6`, follows a fixed system prompt and can use the prebuilt agent tools. Claude Managed Agents (beta) holds those three choices in an agent, made in Python with `client.beta.agents.create`:

```python
agent = client.beta.agents.create(
    name="Coding Assistant",
    model="claude-opus-5-6",
    system="Write short, well-commented Python scripts.",
    tools=[{"type": "agent_toolset_20260401"}],
)
```

Here `client` is an `Anthropic()` instance. The result exposes `agent.id`, which is passed when starting a session, and `agent.version`.